A program manager tracks security work in a spreadsheet, one row per issue, keyed on the identifier from each report. After a developer adds a few lines near the top of a file and the review is rerun, an old issue shows up under a new identifier. The reports come from the attack surface analysis in the Claude Security plugin for Claude Code, and this behavior is expected.

Each finding has an id, named `claudeSecurityPluginFindingId`, and that id changes when the finding's line moves. The added lines pushed the flagged code down, so the same finding came back with a different id. A new `claudeSecurityPluginFindingId` in a later report therefore does not show by itself that a finding is new, and she has to check whether the line has simply moved.